**Q: Our platform team is building an in-house proxy for Claude Code. Can it keep just the prompt text from each request and discard everything else before passing it upstream?**

No. The proxy you describe is an LLM gateway, meaning a proxy your organization runs between Claude Code and the model provider. Claude Code sends headers and fields in its requests, and a gateway must forward certain ones of them, so stripping a request down to the prompt removes parts the gateway is required to pass along.

Anthropic's gateway compatibility guide for Claude Code describes what Claude Code sends to a gateway and names the headers and fields that must be forwarded. Have your team check the proxy's pass-through behavior against that guide.